**Briefing for security analysts: guided workflows and tools in the Reco connector**

The Reco connector, which gives Claude access to Reco security data through an MCP server, supplies two things an analyst should know by name: its guided workflows and its tools.

There are four guided workflows. One resolves an identity across systems, and another investigates recent activity. The remaining two run a compliance gap analysis and surface the highest-severity open issues.

The tools are easiest to remember by subject. For people and accounts, the connector has `list_identities`, `list_accounts` and `list_groups`, along with `list_external_business_units`. Applications and their connections are the subject of `list_apps`, `list_app_instances`, `list_apps_comments`, `list_saas_to_saas` and `list_integrations`, while `list_ai_agents` is named for AI agents. Other assets appear in `list_devices`, `list_files` and `list_ip_addresses`.

Threats and activity account for six tools. Alerts have two, `list_threat_alerts` and `get_threat_alert`. Records of activity are the subject of `list_events` and `list_audit_logs`. The set is completed by `list_threat_detection_policies` and `list_exclusions`.

Five tools deal with security posture. Issues and the comments on them correspond to `list_posture_issues` and `list_posture_issues_comments`. The other three are `list_posture_checks`, `list_posture_entities` and `list_posture_score_history`.

Counted together, the 13 identity, app and asset tools, the six threat and event tools and the five posture tools make up the 24 that the Claude marketplace names for Reco.